**Q: Claude Code keeps paging through my big schema file in chunks. I'd like it loaded in a single read. Is that possible without changing any limits?**

Yes, on Claude Code v2.1.296 or later. Ask Claude for the entire file, for example "read the entire schema file in one call." Claude can then set `allow_large: true` on its Read tool call, which goes past the default limits.

This works when the context window has room for the content, so asking doesn't guarantee a single read in a session whose context is nearly full. Claude is the one that sets the parameter, and your part is the request for the whole file. Otherwise, Claude reads a large text file in pages with `offset` and `limit`.